**I noticed `DANGEROUSLY_BIND_ALL_INTERFACES=true` is already set in the MCP Inspector Docker image. Does that mean my whole network can see it?**

Not by itself. The MCP Inspector v2 image sets that variable out of necessity: inside a container, the Inspector has to bind `0.0.0.0` or traffic published with `-p` couldn't reach it. The opt-in applies to the container's interfaces and has no say over the host's. Your publish flag decides which host interfaces expose the Inspector. With `-p 127.0.0.1:6274:6274` only your machine can connect, while a bare `-p 6274:6274` opens it on every host interface and so to your whole network.